**Telemetry flush on clean exit (Claude Agent SDK)**

The exit flush is the Claude Code CLI's last attempt to send pending OpenTelemetry data when its process ends cleanly. The Claude Agent SDK runs that CLI as a child process, and the CLI does not send each record as it is created: it collects telemetry into batches and exports them on an interval. Whatever is still queued at shutdown depends on the flush. A short timeout bounds the flush, so a collector that is slow to respond can still cause spans to be dropped even though the process exited normally.